**Q: My system prompt is full of lines like "be extremely thorough" and "use your tools whenever you can." Older Claude models needed that. Should I carry it over to Claude 4.6?**

Scale it back. Those lines are "anti-laziness" prompting: guidance that pushes the model to be more thorough or to use tools more aggressively. Claude 4.6 models are more proactive than earlier ones, so they might overtrigger on instructions that previous models needed, acting on them more than you intended. As part of the migration, find the places where your prompt urges extra thoroughness or heavier tool use, and reduce that guidance. If a Claude 4.6 model seems to overdo tool calls after an upgrade, these inherited instructions are worth checking.